A house rule at a regional airline says internal tools may call only non-beta SDK methods. A developer there wants a Go console for running the company's Claude organization and needs to know which screens the rule allows.

The Admin API covers that work, and on September 30, 2026 its methods for ten areas left beta: organization info, members, invites, workspaces, API keys, rate limits, service accounts, workload identity federation, customer-managed encryption keys, and compliance settings.

The change shipped in Go SDK 1.77.0, alongside Python SDK 1.10.0, TypeScript SDK 0.130.0, C# SDK 12.52.0, Java SDK 2.67.0, PHP SDK 0.53.0, Ruby SDK 1.75.0, and `ant` CLI 1.37.0. The methods were called under `client.organization` and `ant organization`, while `client.beta.organization` and `ant beta:organization` stayed in those releases. Screens for any of the ten areas satisfy the rule when they use the non-beta path.